School administrators asked for two automations from the same developer. The first updates bus-route assignments in a district web portal whose tables appear only after scripts run. The second moves between a desktop timetabling program and a spreadsheet application.

Claude Platform has a different tool for each. The portal job suits the browser use tool (`browser_toolset_20260801`), which is the choice when a task stays inside webpages and means acting on them, or when pages build their content with JavaScript. Both conditions hold here. Claude gets the page's structure, such as elements and forms, as well as screenshots and viewport coordinates.

The timetabling job leaves the browser and needs a whole desktop, so it calls for the computer use tool instead. That tool works through screenshots and coordinates alone. The deciding question for each new request is whether the work ever steps outside webpages.